The Claude Skills Cookbook is a guide kept in the `skills/` folder of Anthropic's GitHub repository anthropics/claude-cookbooks. Its subject is Claude's Skills feature, applied to three kinds of work: document generation, data analysis and business automation. The guide has two strands. One demonstrates Claude's built-in skills for creating Excel, PowerPoint and PDF files, and the other shows how to build custom skills for specialized workflows.